**Q: Our package mirror requires authentication. Does our admin enter one shared credential for Claude Science, or how does this work?**

Each person adds their own login. In the Claude desktop app, go to **Science** in the sidebar, or **Settings > Capabilities** if **Science** isn't shown. Under **Package mirror**, select **Add** next to **Your login**, and save your username and password or token.

You can use a file instead. Add this line to `.claude-science/conda/.netrc` in your home folder, filling in your own values:

```
machine MIRROR_HOST login USERNAME password TOKEN
```

Create the file if it doesn't exist, and make it readable only by you. Restart the Claude desktop app to finish the mirror setup.